**Messages that mean Claude isn't following your pull request**

If a reply in Claude Code includes `I can't watch`, `is running on pull request`, or `/steward didn't start.`, Claude hasn't begun following up on your pull request, and the message gives the cause. Normally that follow-up would begin once `/ship` finishes reviewing the change, or as soon as `/steward` is entered for a pull request that's already open. The term for this continuing work on a pull request is a watch.